`plugin_warnings` lists, in a Validate Plugin Marketplace Archive report, one entry for each plugin that has warnings. An entry holds the plugin's `name` and a `warnings` array, whose items in the example report have `error_code` and `message`:

```json
"plugin_warnings": [
  {
    "name": "name",
    "warnings": [
      {
        "error_code": "marketplace_sync_zipball_symlink_dangling",
        "message": "message"
      }
    ]
  }
]
```

`marketplace_sync_zipball_symlink_dangling` is a sample warning code. Warnings never turn the report's `valid` field false. The Plugins API is available to Claude Enterprise organizations only, not to Claude Platform (Claude Console) organizations or ones with HIPAA readiness enabled.